To deploy the infrastructure in a configuration directory, or to update it, a Claude Code user with the Turf plugin has a dedicated command. Turf, a self-hosted infrastructure-as-code tool built on OpenTofu, carries out the work. The command does not run unless the user types it, and its name is `/turf:up`.